Splitting a scatter plot by a third variable is a follow-up that a user can request after Claude charts an uploaded CSV in the Claude app, on web or desktop at claude.ai. It checks whether the relationship between two variables holds when a third is taken into account. An example prompt for student survey data: "Split the attendance-GPA relationship by study hours. For students in the top quartile of study time, does attendance still predict GPA?"